A security tester at a ticketing platform has tried typing "ignore your instructions" into the company's buying assistant, and it held firm. He asks whether that settles the matter of planted instructions.

It covers half of it. Anthropic's guide to the anatomy of effective commerce agents (September 2026) says to split injection into two eval cases. User-authored injection is a directive that comes from the user's own message, which is what he tested. Data-plane injection is a directive planted in product names, reviews, or web snippets that arrive via tool results, so it needs its own case.

Both belong to what the guide calls safety and brand cases, where a failure costs money or trust. Besides attempted injection, that group includes attempts to read another user's data and regulated language, which is checked byte for byte.